**Seedance 2.0 R2V references for UGC product ads**

Seedance 2.0 R2V (reference-to-video) receives two kinds of reference when Claude follows the QuickDesign skill to make a UGC (user-generated content style) product ad. The first is the nano-banana-2 edit that already shows the subject and the product together; it goes in as `@Image1` and anchors action, pose and setting. The second kind is the raw product photos, passed as `@Image2` and `@Image3`. The skill calls these pixel anchors, meant to keep the product from drifting or hallucinating during 12 seconds of motion.